**Q: About to delete an EFS customer's user profile that has a linked workspace. What comes first, before I touch the archive button?**

Start by stopping every request that carries the customer's user profile ID. Then have the customer respond to any open Safety Cases, and wait until those cases close. On Claude Platform, these two actions make up the first step of deleting the user profile of an Enterprise Frontier Safeguards (EFS) customer.

They come ahead of archiving for a specific reason. Archiving a linked workspace detaches its bucket, and once the bucket is detached, Anthropic might not read a Safety Case response. Archiving can't be undone. With the cases closed, you save or delete files, archive each linked workspace, wait 3 hours if a bucket was attached, and send the delete request.